**`WebFetch(domain:…)` patterns in deny and ask rules**

`WebFetch(domain:…)` is a Claude Code permission rule that names a site. In version 2.1.359 (January 5, 2027), rules of this kind in `permissions.deny` and `permissions.ask` gained two readings. A leading dot began to mean the site together with its subdomains, and a `:*` suffix began to mean every port:

```
WebFetch(domain:.example.com)
WebFetch(domain:example.com:*)
```

The first line matches example.com and its subdomains. The second matches example.com on any port.